**One approval setting that now reaches coding sessions**

Ingrid supports an engineering group at a manufacturing company. She had switched off lasting "always allow" approvals for MCP tools in Claude Desktop, and she kept a note reminding herself that coding sessions behaved differently, especially on the Windows machines running Linux environments and on remote servers.

The managed configuration key involved is `mcpPersistentAlwaysAllowEnabled`. In Claude Desktop v2.42304.0 (2026-10-15), setting it to `false` began to also apply to Code sessions in three places: on the device itself, in WSL (Windows Subsystem for Linux), and over SSH.

Ingrid needs no extra key. She keeps `mcpPersistentAlwaysAllowEnabled` at `false`, makes sure every machine has v2.42304.0 or later, and tells developers that the setting covers their local, WSL and SSH Code sessions from that release on.